Imagine a Claude Haiku 5.5 service that runs with thinking `disabled` and then starts adding system messages with `effort` in `output_config`. Those requests get a 400. A Claude Sonnet 5.5 service hits the same status code if its thinking setting is `between_tools`. The fix in both cases is to turn thinking on, because these two models allow per-message `effort` (beta `mid-conversation-output-config-2026-07-01`) only while thinking is on.